**Briefing: the MCP Instana Server plugin**

MCP Instana Server is a plugin listed in the Claude marketplace on claude.com. Its page is at https://claude.com/marketplace/plugins/mcp-instana-server.

*Purpose.* The listing describes the plugin in a single line: "MCP Instana Server for Observability." That line is the plugin's name with the words "for Observability" added, so observability is the purpose that the listing gives for it.

*Maker.* The listing credits the MCP Instana Team, in a line that reads "Made by MCP Instana Team." Anthropic appears on the page in a different role, as the party that verifies developer identity.

*Developer tier.* The page has a field called "Developer tier," and for MCP Instana Server its value is Verified. The listing defines the term this way: "Verified plugins come from developers whose identity Anthropic has verified." The definition concerns who the developer is. Applied to this plugin, it means that MCP Instana Server comes from a developer whose identity Anthropic has checked and confirmed.

*Adding it.* An "Add to Claude" link appears on the page, and it opens in a new tab.